The Plugin Developer Toolkit (plugin-dev), a toolkit for building Claude Code plugins, comes with reference material alongside its 7 skills. According to its claude.com marketplace listing, it includes 12+ working examples, 6 validation scripts that the listing calls production-ready, and approximately 21,000 words of documentation. The example count is given as a minimum and the word count as an approximation.